A volume discount on the Claude API is negotiated case by case, and it might be available to users with high volume. Discounts for academic and research use might be available as well. Neither is guaranteed. Teams running high-volume agent applications can contact Anthropic's enterprise sales team, at `claude.com/contact-sales`, to discuss custom pricing arrangements.